An alert at a ride-pooling company fires whenever the last hour shows no Claude tokens. It stayed quiet on the legacy Usage and Cost API and now pages the on-call engineer repeatedly, though the product works fine.

The alert recently moved to the Usage and Cost Analytics API (beta), which updates more slowly. Legacy usage data typically appeared within about 30 minutes, and legacy cost data was daily. Analytics data typically refreshes within 4 hours of the underlying usage and can take as long as 24 hours, so the latest hour is often simply not loaded yet.

Every response carries a `data_refreshed_at` timestamp. Usage after that moment is missing or partial, so the alert should ignore buckets beyond it. The timestamp is not a completeness guarantee for what came before, because earlier usage might also be incomplete.